A former operations manager has left her job to start a software company whose whole product depends on a language model. She has read plenty of general advice about startups, but she wants to hear people who already run such companies explain which choices mattered most and how they pick the next feature when the models keep changing.

The Code with Claude session "Building AI-native: what three founders bet on and what they'd change" addresses that need. It is a discussion with three people: Varun of Clay, Madhav of Emergent and Shain of CFO Silvia. The session covers two topics. The first is the calls that defined their companies. The second is how they are deciding what to ship next as the frontier, meaning the leading edge of what models can do, keeps moving. The session has its own page in the Code with Claude part of claude.com.